**Q: What does `/incident` do in Anthropic's engineering plugin? Is it just a postmortem writer?**

The postmortem is only the last stage. In the engineering plugin from Anthropic's anthropics/knowledge-work-plugins repository, `/incident` runs an incident response workflow of four parts: triage, communicate, mitigate and write the postmortem. It is started with a description of what is wrong:

```
/incident The payments service is returning 503s
```

Once running, the workflow triages the severity of the incident, drafts communications and tracks the timeline. The postmortem is generated at the end, when the incident has been resolved.